**I assumed `claude plugin test` would load my policy mod first, since it's the mod being tested. Do I really need to say so?**

You do. Being the mod under test gives it no special position. When a Claude Code test file never calls `tier`, the kit loads your mod in the `user` tier, where a tier means a mod's place in the order mods run in.

A policy mod, the kind an organization lists in `prependPlugins` so it can refuse other mods before they load, should be tested from the front of that order. Put this at the top of the test file:

```typescript
import { expect, test, tier } from 'claude-code/testing'

// Load the mod under test ahead of every other mod
tier('prepend')
```

With that call, the policy mod loads ahead of every other mod in the test.